"Get account's TSP information" and "Update an account's TSP information" are the account-level endpoints in the TSP table of the granular OAuth scopes reference, which belongs to the Zoom plugin in anthropics/knowledge-work-plugins. The reference shows only suffixed scopes for them. The first is listed with `tsp:read:tsp:admin` or `tsp:read:tsp:master`, and the second with `tsp:update:tsp:admin` or `tsp:update:tsp:master`.